A newly hired head of security at a mid-sized logistics firm has a week to brief her executive team on how to handle AI systems that act on their own. She wants something written by a practitioner who has approved such systems, with a method she can reuse. One article that fits is "Zero risk isn't the job: a CISO's guide to agentic AI," written by Jason Clinton, Anthropic's Deputy CISO (chief information security officer). It shares the lessons his team learned while adopting agentic AI, along with the risk assessment framework they developed for building and deploying agents securely. In it, Clinton sets out how his team evaluates agents for security risk, explains what "bounded" risk means in practice, and previews where the work is headed.